**We just moved Publishing from "Open" to "Requires review" in Claude Enterprise. The unreviewed skills get pulled automatically now, right?**

They don't. Tightening Publishing, the setting that governs members' submissions to the organization library, leaves everything already published in place. Those items remain in the library until an Owner removes them. The cleanup is yours to do: review the skills in heavy use against your new rule, and remove the ones that fall short. Take care with that last step, because removal is permanent. It deletes the skill and all its versions for everyone, and people who have it turned on lose it immediately.